When a small business owner already has a proposal template, that template comes first. An owner without one still needs a layout to work from, and may want something to keep for future jobs. Anthropic's Small Business plugin (repository anthropics/knowledge-work-plugins) covers both cases in its proposal-builder skill: Claude is instructed to prefer the owner's template, and otherwise to fall back on the layout in the skill's reference file, `proposal_structure.md`, which can also be offered to a first-time template owner as their standard.